`AnthropicInferenceAccess` is an AWS managed IAM policy for Claude Platform on AWS, and no narrower managed policy is sufficient to run inference. It covers synchronous inference as well as batch inference. The policy grants eight entries: `Get*`, `List*`, `CreateInference`, `CreateBatchInference`, `CancelBatchInference`, `DeleteBatchInference`, `CountTokens`, and `CallWithBearerToken`. The last of these lets the principal authenticate with an API key.